**`tests/_alias_httpx.py` in anthropic-sdk-python**

`tests/_alias_httpx.py` is a file in the Anthropic Python SDK's tests that makes `import httpx` resolve to `httpx2`, the library that the SDK's v1 line is built on. The alias exists so that `respx` can mock the client. It applies to tests only. Elsewhere in the repository, code imports the library by its own name, and the vendored files are the only ones that alias it.

```python
import httpx2
```